**Q: I keep wondering when money will settle and what a faster settlement would cost. Does Claude's Cashfree connector have anything for that?**

Six settlement tools appear on the Cashfree connector's Claude marketplace listing. The tool get_next_settlement_date is named for the timing question, and get_instant_settlement_rates is named for instant settlement rates. The remaining four have "on_demand" in their names: get_on_demand_charges, get_on_demand_daily_limit, get_on_demand_eligible_funds and get_on_demand_settlement_activation_status. Each of the six begins with "get." Managing settlements is also one of the tasks that the listing names for Claude through the Cashfree connector, though it states no rates, charges or limits itself.